**Q: Our team runs Claude Code through Amazon Bedrock. Does `/desktop` work for us, and can we use the connectors our company set up in Claude Desktop?**

Yes to both, with conditions. Claude Code 2.1.359 (January 5, 2027) added `/desktop` and `claude --desktop` on Amazon Bedrock, Google Cloud, Microsoft Foundry and LLM gateways. They need Claude Desktop on the same computer, using the same provider account as Claude Code.

The release also brought the connectors that your organization set up in Claude Desktop to Claude Code on those four kinds of provider. The requirement there is again that Claude Desktop and Claude Code use the same provider account. If either feature is missing, first check that both apps use the same Bedrock account.